**Q: I saw a rank fusion example that used 1 for the constant in the denominator, so I assumed 1 is the standard. Then a colleague told me it's 60. Who's right?**

Your colleague has the typical value. In the Reciprocal Rank Fusion (RRF) formula, `RRF_score(d) = Σ(1 / (k + rank_i(d)))`, the constant `k` is typically 60. A value of 1 also works well when you want clearer results.

Claude Academy's "Claude with Amazon Bedrock" course uses both numbers in its hybrid RAG pipeline, which merges vector and BM25 search results. Its worked example sets the constant to 1, while the search method of its Python `Retriever` class defaults to 60 through the `k_rrf` parameter:

```python
def search(self, query_text, k=1, k_rrf=60):
```